**Q: Is Anthropic's healthcare offering for Claude just about writing doctors' notes?**

No. Clinical note-writing is one of four use cases that Anthropic highlights on its healthcare solutions page for Claude. The first is prior authorization, the review of a requested procedure against coverage criteria. The second is insurance claims appeals processing, which deals with denied claims. The third is care coordination and patient messaging triage, meaning the sorting of incoming patient messages. The fourth is ambient scribing for clinical documentation, where a note is generated from a recording of the visit. The note-writing you have in mind falls under that last one.